**Reading the old and new workspace spend thresholds**

To see what a workspace-level API spend limit was and what it became, look at the `workspace_spend_limit_updated` activity that `GET /v1/compliance/activities` returns in Anthropic's Compliance API. The earlier threshold, in USD cents, is in `previous_limit_usd`. The threshold in effect after the change, also in cents, is in `limit_usd`. Code that compares the two should allow for either field being missing or null, since both are optional, nullable numbers.